Rewording a prompt, lowering the effort level and moving to a different model are very different ways to make a Claude app cheaper, yet an eval-driven cost search judges them by one rule. None of them gets an easier path to replacing the configuration already in use. Whichever lever was moved, held-out quality must stay in its band, cost must drop past its margin, and the saving must come about as predicted. These shared checks, registered before round 1, are the adoption gates.